**Rewriting my first message to the editor tool**

*Total beginner with the Claude API. My script gives Claude the text editor tool and sends "Can you fix my code?" What would you change?*

Name the file and describe the problem. "Can you fix my code?" is a less helpful prompt because it states neither. Clear context helps Claude identify the right files and make appropriate changes. A better version in Python:

```python
import anthropic

client = anthropic.Anthropic()

response = client.messages.create(
    model="claude-opus-5-6",
    max_tokens=1024,
    tools=[{"type": "text_editor_20250728", "name": "str_replace_based_edit_tool"}],
    messages=[
        {
            "role": "user",
            "content": "There's a syntax error in my primes.py file that prevents it from running. Can you fix it?",
        }
    ],
)
```

That message supplies the file (`primes.py`), the kind of issue (a syntax error) and the symptom (it won't run). `text_editor_20250728` is the tool type for Claude 4 and later models.